**Claude Opus asks, Claude Sonnet may infer**

Claude Opus models, such as Claude Opus 5.6, are much more likely to recognize that a prompt omits a required tool parameter and to ask for it. Claude Sonnet models, such as Claude Sonnet 5.6, might ask, especially when prompted to think before outputting a tool request, or might infer a reasonable value. For "What's the weather?", a guessed Claude API call could be:

```json
{
  "type": "tool_use",
  "id": "toolu_01A09q90qw90lq917835lq9",
  "name": "get_weather",
  "input": { "location": "New York, NY", "unit": "fahrenheit" }
}
```

None of this is guaranteed, especially with more ambiguous prompts and less capable models.